Yuki is writing a Worker-based ecosystem test project for the Anthropic SDK for TypeScript. She has to put a key into a binding and wonders whether the tests need a real one.

They do not. Steps get `ANTHROPIC_BASE_URL`, which points to the local mock server, and `ANTHROPIC_API_KEY` in their environment, so the client needs no options:

```js
const client = new Anthropic();
```

That key is not a credential. It is a fixed fake value that only the mock server accepts.

Code that has to name a key explicitly, such as a bundler `define` or Yuki's Worker binding, reads the same value from `ECOSYSTEM_TESTS_FAKE_KEY`. A project must never reference `ANTHROPIC_API_KEY` explicitly, so Yuki uses the fake-key variable for her binding.